`name`, `input`, and `id` are the fields of a `tool_use` block that a hand-written Claude Messages API loop depends on. The first two say which tool to run and with what arguments. The `id` is repeated as `tool_use_id` in the `tool_result` you return. In the Python SDK, with `execute_tool` as your own function:

```python
for block in response.content:
    if block.type == "tool_use":
        result = execute_tool(block.name, block.input)
```

If the request enables Resumable Messages, a beta feature, the tool calls can sit in earlier responses of the turn.